**Checking my understanding of Zoom meetings in React Native: attendees and hosts go through different calls, and the ZAK goes with the host one. Right?**

That matches the React Native Meeting Embed flow in the partner-built Zoom plugin for Claude. An attendee enters a Zoom meeting through `joinMeeting`. A host starts one through `startMeeting`, and that is the path the guide pairs with the ZAK token, writing it as "host + ZAK". Either call comes after the backend has issued the SDK JWT for the mobile client and the app has run `initSDK`. For backend handling of both the SDK JWT and the ZAK, the guide points to the plugin's `zoom-oauth` skill.